Quality and Support are the last two categories of the pre-release checklist in `marketplace-considerations.md`, the marketplace reference of the command-development skill in the plugin-dev plugin (anthropics/claude-plugins-official). For a Claude Code slash command about to be distributed, Quality concerns the state of the command itself, while Support concerns what users can turn to for help.

```markdown
Quality:
- [ ] No TODO comments
- [ ] No debug code
- [ ] Performance acceptable
- [ ] Security reviewed
- [ ] Privacy considered

Support:
- [ ] README complete
- [ ] Troubleshooting guide
- [ ] Support contact provided
- [ ] Feedback mechanism
- [ ] License specified
```